**Applying and removing access policy for Claude Code sessions**

Administrators put access policy on the Claude Code sessions in a scope by binding an agent proxy profile, a named policy bundle that can be reused across parts of the organization. Unbinding takes the policy off sessions in that one scope, whereas deleting the profile strips it from every place it was bound. In the Claude Compliance API's `GET /v1/compliance/activities`, those three actions appear as `ccr_agent_proxy_profile_bound`, `ccr_agent_proxy_profile_unbound` and `ccr_agent_proxy_profile_deleted`. Creating and reconfiguring a profile appear as `ccr_agent_proxy_profile_created` and `ccr_agent_proxy_profile_updated`.